`deniedMcpServers` is Claude Code's MCP denylist. A server that matches one of its entries is blocked when the entry sits in managed settings, user settings, or the settings passed with the `--settings` flag. Claude Code checks the denylist before the allowlist, and a blocked server stays blocked even if `allowedMcpServers` also matches it. In-process `type: "sdk"` servers registered by the app that started the session, other than the desktop app's connectors, skip this check.